**Q: New to Claude Code here. I want to let Claude try a risky refactor without touching the checkout I'm working in. Is there a built-in option?**

Start the session with the `--worktree` flag. Claude Code creates a new git worktree, a separate working copy of your repository, and runs the session there, so the changes Claude makes stay isolated from your main checkout.

Be aware of the default: `--worktree` checks out the whole repository into the new worktree. In a large repository you can narrow that with the `worktree.sparsePaths` setting, which uses git sparse-checkout to write just the directories you list, plus root-level files, so the worktree starts faster and takes less disk space.